Claudeforce is the step by which Salesforce and Anthropic deepened their partnership in August 2026. It brings Salesforce's data, workflows, business logic, and governance directly into Claude. The move followed October 2025, when Salesforce had named Claude a preferred model for Agentforce 360 and the first model fully contained inside its trust boundary.